**Q:** In a Claude Tag credential, do I nest the settings under the type's name, like `auth.basic.username`?

**A:** No extra nesting is needed. With the Claude Tag API (beta, available to Claude Enterprise organizations only), the type's name goes in `auth.type`, and that type's fields sit next to it in the same `auth` object:

```json
{
  "auth": {
    "type": "basic",
    "username": "YOUR_USERNAME",
    "password": "YOUR_PASSWORD"
  }
}
```

The same flat layout applies to each of the four Bundle credential types that the API can add, update and delete: `bearer`, `basic`, `gcp_service_account_key` and `oauth2_jwt_bearer`. Only the value of `type` and the fields beside it change from one to another.